**Worked example: following an NDA request with the Chamelio connector**

This example follows a member of an in-house legal team who handles non-disclosure agreements (NDAs) through the Chamelio connector for Claude. The first two prompts come from Chamelio's listing on the Claude marketplace, which also suggests a contract lookup: "find our MSA with Acme and summarize the key terms", where MSA stands for master services agreement.

**Checking the queue.** The user asks, "which NDA requests are still waiting on legal review?" Through the connector, Claude can see which tasks are in progress, what step each is waiting on, and who is involved, so it can pick out the requests that sit at the review step.

**Opening a request.** Next comes "start a new NDA request for Anthropic". An NDA request is one example of a workflow run, and Claude can start one. It does so only after confirming the values with the user.

**Collecting the result.** Once a workflow is completed, the user can ask for the signed document, and Claude can get a download link for it.

Seven of the connector's 17 tools have names that refer to workflows, tasks or users:

- Workflows: `list_workflows`, `get_workflow_schema`, `initiate_workflow`
- Tasks: `list_tasks`, `get_task`
- Users: `list_users`, `get_current_user`